**Q: Strange one: our PHP, Go and Ruby services each misbehave differently on user profiles with Claude Models on Google Cloud (Anthropic managed). Three separate bugs?**

Probably one cause, outdated SDK clients, showing up in three ways. PHP before 1.3.0 sends user profile calls to the workspace URL, and so do Python before 2.3.0, TypeScript `@anthropic-ai/google-cloud-sdk` before 1.1.1, Java before 3.3.0 and C# `Anthropic.GoogleCloud` before 1.0.1. Go before 2.3.0 is limited differently: it has only `client.Beta.UserProfiles`. Ruby before 2.3.0 raises `NotImplementedError`.

Check the installed version in each service against those numbers. Moving all three to the latest SDK client addresses the problem, and calling the organization-level base URL is the alternative where an upgrade has to wait.